**Q: I saw mentions of an iTerm2 teammate option and an AWS credential refresh in Claude Code's login menu. When did those arrive, and why don't I see the AWS one?**

Both arrived in Claude Code 2.1.186. The first is the `teammateMode: "iterm2"` setting, which came with a warning shown when auto mode cannot find the `it2` CLI.

The second is an option in `/login` labeled "Claude Platform on AWS - refresh credentials". It is conditional: it appears when `awsAuthRefresh` is configured. If the option is missing from your `/login` menu, check that you are on 2.1.186 or later and that `awsAuthRefresh` has been configured.